**Which tool calls can be answered as still running?**

Running a tool on the application's side isn't enough to let its result arrive late. The bash, text editor, memory and computer use tools are Anthropic-schema client tools, and the Claude API doesn't let their calls be async. The same exclusion covers server tools, MCP connector tools and the wait tool that Claude uses to pause for results. What remains is the custom tool defined in the request's `tools`, the only kind whose call can take `status: "running"` as a first result and so become an async call.